A QA engineer at a logistics firm is planning how to test a voice agent and wants to know exactly which test-related operations Claude can call before he designs his process around them.

The Vapi MCP connector for Claude, which works in a user's Vapi account, lists simulation tools for testing Vapi voice agents before launch. They include:

- Creating: `create_simulation`, `create_simulation_personality`, `create_simulation_scenario`, `create_simulation_suite`
- Fetching: `get_simulation_run`, `get_simulation_run_item`
- Listing: `list_simulations`, `list_simulation_personalities`, `list_simulation_runs`, `list_simulation_scenarios`, `list_simulation_suites`

The names cover simulations, personalities, scenarios, suites, runs and run items. Together they back the connector's stated testing workflow of creating simulations, running them against an agent and reviewing the results.